Anthropic's text watermark identifies neither the developer who sent a request to Claude nor that developer's organization. It is a mark present in text generated by supported Claude models, and information about the requester is not part of it. A company that calls the Claude API and publishes the resulting text is therefore not embedding details about itself or its developers through the watermark. Anthropic's post "How Claude's text watermark works" provides background on the mark.